Getting changes from the claude.ai Security posture page into a security information and event management (SIEM) system may be done already. The deciding question is whether the organization ingests the full feed of activities from the Compliance API, which must be enabled beforehand. If it does, the changes that the page records about Anthropic's recommended security controls are among what the SIEM holds, since they travel in the Activity Feed.